An infrastructure engineer at a video game studio connected the studio's own storage bucket to its Claude Platform workspace. Weeks later he notices that Anthropic's systems are reading from the bucket as well as writing to it. He had pictured a one-way drop, and he considers removing the read permission.

Both directions are part of how customer-owned storage works under Enterprise Frontier Safeguards (EFS), the Claude Platform program that lets an organization bring its own storage and do its own review. Anthropic's systems write the organization's Sealed Safety Data to the bucket. They then read that data back in order to run automated safety monitoring, the fully automated check of prompts and responses for misuse.

The reads he sees serve that monitoring, so he leaves read access in place alongside write access. If the bucket is on Amazon S3, he can look at Anthropic's calls in AWS CloudTrail.